**Are Claude Code dynamic workflows terminal-only?**

*I figured workflows were an interactive CLI thing. Our team also uses the Desktop app, IDE extensions and scripted runs. Do I need a different off switch for each?*

Dynamic workflows, the scripts Claude writes to orchestrate many subagents, aren't limited to the terminal. They're available in the CLI, the Desktop app, the IDE extensions, non-interactive mode with `claude -p`, and the Agent SDK.

You don't need separate controls per surface, because the same disable settings apply on all of them. A setting such as `"disableWorkflows": true` or the variable `CLAUDE_CODE_DISABLE_WORKFLOWS=1` is the same switch whether you're in an IDE, Desktop, `claude -p` or the Agent SDK.